**Briefing: three tool families in Raindrop's MCP server**

Raindrop's Claude marketplace listing names the tools that its MCP server makes available to a coding assistant. A tool here is a named operation that the assistant can call. Grouping the names by the object they mention gives the three families below. The grouping follows the tool names, which the listing presents alphabetically.

*Evals and datasets.* This is the largest of the three families, with nine names. Seven mention evals: `create_eval`, `create_eval_suite`, `compare_eval_runs`, `delete_eval`, `delete_eval_runs`, `clear_eval_label`, and `export_eval_labels`. Between them, those names refer to evals, eval suites, eval runs, and eval labels. The remaining two mention datasets: `create_dataset` and `add_dataset_rows`.

*Signals.* Four tools relate to signals. Two create them, `create_signal` and `create_rql_signal`, and two share the phrase "auto_tune", `auto_tune_code_signal` and `apply_auto_tune_run`. The server also offers `count_matches` and `dismiss_stumble`, whose names mention matches and a stumble.

*Dashboards, annotation, and memory.* Six tools fall here. Dashboards have `create_dashboard`, `edit_dashboard`, and `annotate_dashboard`. A second annotation tool, `annotate_items`, names items as its object. Memory has a matching pair, `create_memory` and `delete_memory`.

Many of these Raindrop tool names begin with verbs of change, such as create, edit, add, apply, clear, and delete, while others begin with compare, count, or export.